A cocktail-menu writer sends `speed` on its non-streaming Claude requests. For the backup model that handles declined requests, the developer wants that setting gone entirely and everything else kept.

Entries in the client-side refusal fallback middleware's list (beta) follow three rules. A field with a value replaces the request's value. A field set to `null` is removed from the retry. A field left out keeps whatever the request had.

```json
{"model": "claude-sonnet-5-6", "speed": null}
```

Here the model is replaced, `speed` is dropped, and the other fields are unchanged. Omitting `speed` would have kept it.

`output_config` is treated one subfield at a time under the same three rules, so changing one subfield leaves the others intact. For streaming in TypeScript, C#, Java and Ruby, only `model` and `speed` from an entry apply.